**I set `chatTabEnabled` to `false` in Claude Desktop on 3P and nothing changed. Isn't that the switch for Chat?**

On current versions, Unified Claude decides whether users have Chat in Claude Desktop on third-party (3P). It has two relevant states:

* **On, the default:** chats and tasks are combined into one experience.
* **Off because `desktopHome` is set to `off`:** users don't have the Claude tab.

Claude Desktop ignores `chatTabEnabled`, `chatAdvancedFileAnalysisEnabled` and `coworkTabEnabled` in both states, so changing `chatTabEnabled` has no effect there. `chatTabEnabled` and `chatAdvancedFileAnalysisEnabled` control Chat only where `desktopHome` is unset and Unified Claude is off, for example in some earlier versions of Claude Desktop.